The session budget is the spending cap of a Claude Managed Agents (beta) session, and it counts the dynamic workflow runs that the session's agent starts. It has to be set when the session is created, since a session that already exists can't be given one. Once the session reaches the budget, its runs pause. Raising the budget or removing it resumes the runs that the budget paused. The amount is stated in cents, so `"500"` is $5.